With cURL, `POST https://api.anthropic.com/v1/sessions` plus a `budget` creates a spend-capped session in Claude Managed Agents (beta `managed-agents-2026-04-01`). `HEADERS` is a bash array of `-H` flags for `Content-Type: application/json`, `x-api-key`, `anthropic-version: 2026-10-21` and `anthropic-beta: managed-agents-2026-04-01`.

```bash
curl -X POST https://api.anthropic.com/v1/sessions \
  "${HEADERS[@]}" \
  -d '{
    "agent": { "type": "agent", "id": "agent_abc123" },
    "environment_id": "env_abc123",
    "async_tools": { "type": "enabled" },
    "budget": {
      "type": "limit",
      "max_list_cost": { "amount": "2500", "currency": "USD" }
    }
  }'
```

The amount `"2500"` is in cents and equals $25.00. The `agent` object refers to an agent that already exists, and this request gives it no `version`.